**A teammate was just made a Claude Ship admin. Does that affect Claude Approvals at all?**

It does, in two ways. A Claude Ship admin can turn off the organization policy, the Claude Approvals rules set for the organization, and can turn off Claude Approvals itself. Approvals is the feature that adds a check to GitHub pull requests reporting who has to approve them.

Include Claude Ship admins when you list who can loosen your review setup. They aren't the only ones with these controls: someone with an Owner role in the Claude organization can also turn off the organization policy or turn off Approvals. Editing a policy file in a repository is a separate matter that GitHub permissions decide.